**The anthropic and @anthropic-ai/sdk packages**

`anthropic` is the package name of Anthropic's Python SDK, and it is installed with pip:

```
pip install anthropic
```

`@anthropic-ai/sdk` is Anthropic's TypeScript SDK, which is used with Node and npm. Most demos in the Claude Platform 101 course use the Python SDK. The lessons "Your first API call", "What is tool use?" and "Building with Claude Code" use the TypeScript one.